# Server Card, Registry entry or live connection: where does this MCP information go?

A vendor describing a Model Context Protocol (MCP) server has three places to put information: a Server Card (the static pre-connection document from SEP-2127, a Final Extensions Track proposal created 2026-01-21), an MCP Registry entry in the `server.json` format, or the running server. The guide below reflects the design as SEP-2127 accepted it.

| You want to convey | Use |
| - | - |
| How to reach a remote server | Server Card |
| A locally installable package and its runtime configuration | `server.json` |
| A card's remote details inside a Registry listing | A Registry entry that references or embeds them |
| Installation hints attached directly to a card | Namespaced `_meta` on the card |
| Tools, resources or prompts | `tools/list`, `resources/list`, `prompts/list` |
| MCP capabilities or extension support | Live protocol negotiation |

**Local packages.** Cards cover remote connectivity and nothing else. The Registry owns the `server.json` schema, and the Server Card extension has no `Server` superset and no package-installation types to borrow.

**Primitives.** Tools, resources and prompts are left out of cards on purpose. What a server exposes can differ by authenticated user, session, configuration, feature flags and deployment state, and a static document cannot reliably capture that. No viable substitute currently exists for listing them at runtime with the logged-in user's identity.

**Capabilities and extensions.** The initial card format does not advertise them, for the same reason. They describe negotiated runtime behavior, which can hinge on the client, identity, configuration and deployment state. A future revision can add such fields after it defines how static claims relate to runtime variants.